**`text` blocks no longer hold everything between tool calls**

`text` blocks carry all of the text between tool calls on Claude Opus 5, Claude Opus 4.8, 4.7, 4.6, 4.5 and 4.1, and Claude Sonnet 5. Claude Opus 5.6 splits that text: short remarks remain in `text` blocks, while anything longer than a sentence or two moves to `thinking` blocks that are empty by default. An agent interface written against the Messages API for one of the older models might therefore stop showing the longer passages after the switch, and no error signals the loss.